**`[Environment]::Is64BitOperatingSystem` for the 32-bit Windows error**

`[Environment]::Is64BitOperatingSystem` tells you which cause lies behind "Claude Code does not support 32-bit Windows". Run it in the same PowerShell window that produced the error:

```powershell
[Environment]::Is64BitOperatingSystem
```

- `True`: the operating system is fine. Close the window, open `Windows PowerShell` without the x86 suffix, and run the install command again.
- `False`: you are on a 32-bit edition of Windows. Claude Code requires a 64-bit operating system.